A timer in a video-subtitling tool posts "still working" every half minute, whether or not Claude Fable 5.2 has said anything, and editors learn nothing from it. Where the platform supports mid-conversation system messages, the developer's agent loop can prompt a real update.

1. Set `thinking.display` to `"updates"` (beta, header `thinking-display-updates-2026-08-18`) or `"summarized"`.
2. Count consecutive tool-calling steps that have no `text` block and no `thinking` block containing text.
3. After several in a row, append this reminder after the latest tool results:

```text
The user hasn't heard from you in a while: say in a few words what you're doing, then continue.
```

Send it as a turn-scoped system message with `clear_at: "next_user_message"` (beta, header `mid-conversation-system-clear-at-2026-08-21`). Keep every reminder in `messages` on later requests, since removing or rewording one invalidates the thinking blocks that follow it.